A fintech platform team keeps adding internal services to one shared tunnel. They had 99 routes, then added an MCP server for ledger lookups plus a route for its OAuth authorization server. Now the tunnel client won't connect, and even tools that worked for months are unreachable.

They have gone over the route maximum for an MCP tunnel in Claude Enterprise, which is 100 per tunnel. All routes count toward it, and a route for an OAuth authorization server counts like any other. The two additions brought the total to 101.

Exceeding the limit affects more than the newest route. Above 100, the tunnel stack's client can't connect, and none of its routes work. The fix is to bring the tunnel back to 100 routes or fewer, with the OAuth routes included in the tally.